**Q: I saw a plugin called "mabl" in the Claude marketplace. What is it for?**

The mabl plugin, listed in the Claude marketplace on claude.com, is the MCP server for mabl, a test automation product. Its purpose is summed up in the listing's tagline: "Author, run, edit, and analyze end-to-end tests." The server exposes mabl's functions as named tools, such as `create_mabl_test`, `edit_mabl_test_steps` and `analyze_mabl_failure`, which you and your coding agents can use to work with automated end-to-end test suites. The marketplace page for the mabl plugin carries an "Add to Claude" link that opens in a new tab.